TAMKO Building Products ranked reliability first among the four business levers it chose for AI, ahead of inventory, R&D and pricing. CEO David Humphreys gave Anthropic the reason: when TAMKO is sold out, each point of uptime on one of its roofing lines is worth about a million dollars a year. The company reported a gain of five points of uptime across its roofing lines in twelve months. It said the gain came without extraordinary capital or a meaningful change in maintenance staffing.